**Events that make users sign in to a managed MCP server again**

An administrator who changes `oauth.scope` or `url` on a managed MCP server entry sends that server's Claude Desktop users through sign-in once more. Other causes lie with the tokens. A browser sign-in may have produced no refresh token, so the connection ends when the access token expires. The authorization server may also refuse the client or the refresh token, for example by returning `invalid_client` or `invalid_grant`. In these token cases, the user sees **Reconnect** in Claude Desktop.